A two-person team is building software for a translation agency. One feature rewrites a single paragraph on demand, with the team's own code deciding every retry and follow-up prompt. Another feature must work through a whole folder of manuals in the background while the project manager does other things.

Anthropic offers two ways to build with Claude, and these features fall on different sides. The Messages API gives direct model prompting access and is best for custom agent loops and fine-grained control, so it suits the paragraph rewriter. Claude Managed Agents, which is in beta, is a pre-built, configurable agent harness that runs in managed infrastructure. Its strengths are long-running tasks and asynchronous work, which describes the folder job. For the second feature the team configures the provided harness, while for the first it writes the loop itself.